**Q: I assume industry matters most when picking peer companies for a comps valuation. Does the initiating-coverage skill in Anthropic's financial-services repository agree?**

Yes. The valuation reference of that skill, part of the equity-research plugin in anthropics/financial-services, names the same industry or sector as the primary criterion for choosing comparable companies. It adds four others: a similar business model and revenue streams, comparable size (market cap and revenue), a similar growth profile and margins, and similar end markets and geographies.

The peer group is then narrowed. A typical universe starts with 8-15 companies, drops those with unique circumstances, and finishes as a final set of 5-10 companies.